A video hosting service has a Claude agent that works with slow-running transcoding jobs through tools. The developer wants to replay thousands of saved agent conversations in bulk at lower cost, but the copied requests fail validation.

Those conversations use async tools, which aren't available in the Message Batches API, the Claude Platform feature that processes many Messages API requests asynchronously. Two things trigger a validation error in a batch request: a `status` field on a `tool_result` block, and the `wait_20261101` tool.

Ordinary tool use is supported in batches, so the restriction is specific to async tools. To batch the conversations, the developer must leave `status` off every `tool_result` block and omit `wait_20261101`. Conversations that depend on async tools have to stay out of the Message Batch.